**Elapsed-time clock: an outlier behind the physics average**

The elapsed-time clock (a seconds marker added before each request) and the "time matters" sentence lowered a single Claude Opus 5.5 agent's average time by 14% on Anthropic's internal set of 70 physics problems, at `medium` effort. One problem accounts for the entire drop. On it, the agent without the two changes ran code for about half an hour per attempt. With that problem excluded, average time is about the same with and without the changes.